**Q: A colleague told me the Runway (runway.team) connector for Claude is read-only, so agents can look things up but can't change anything. Is that right?**

No, your colleague is mistaken. Looking things up is one of four uses of the Runway (runway.team) connector for Claude. You can ask agents for information about your org, your apps and your releases. You can also have agents take actions that move releases forward. Agents can interact with builds and buckets in Build Distro, and they can manage your team and organization in Runway. The tool names reflect this mix: alongside lookups like `get_org` and `get_app`, the connector includes `create_release`, `create_build_bucket` and `create_user_group`.